Grant-rfp-writer, a skill in Anthropic's small-business plugin, treats a solicitation's evaluation section as a published scoring rubric. It says that pages and effort belong in the most heavily weighted parts of the response. According to the skill, writing the interesting section instead of the valuable one loses by a margin that reallocating the effort would have covered. Its bad example spends eight polished pages on a management plan worth 10 points and two thin pages on past performance worth 30 points.